# The Events of a Dynamic Workflow Run in Claude Managed Agents

In a Claude Managed Agents multiagent session (beta, header `managed-agents-2026-04-01`), an agent with dynamic workflows can start a workflow run, which spreads work with many pieces, such as hundreds of documents, across session threads. A client never sees the workflow itself or the agent's calls that start and manage runs. It follows a run through events on the primary thread's stream, and listing the session's events returns them as well. These events have no webhooks.

There are seven event types. One announces the run: `workflow_run.created`. Three report its state: `workflow_run.status_running`, `workflow_run.status_idle` and `workflow_run.status_ended`. One reports trouble: `workflow_run.error`. Two mark progress: `workflow_run.phase_started` and `workflow_run.phase_ended`. All seven have a `workflow_run_id` field.

The `workflow_run.created` event introduces the run. Its `workflow_run_id` begins with `wrun_`. Its `name` comes either from the model or from the server, and its `description` is `null` if the workflow supplies none. The `phases` field holds the phases that the workflow declares, and every entry has an `id`, a `name` and a `description`. A status event comes after `workflow_run.created`.

At the other end of a run's life stands `workflow_run.status_ended`, which is always the final status event. Alongside `workflow_run_id` it delivers `result`, a union on `type` with three shapes today:

```json
{"type": "completed"}
{"type": "stopped"}
{"type": "error", "error": {"type": "...", "message": "..."}}
```

A `completed` result means that the workflow finished, and it is no sign that the work passed.